A programming instructor wants a small, pretend shop codebase for her students to read, and she wants its expected behavior written down so that students have something to check the code against. One candidate is tinyshop, sample data in Anthropic's claude-cookbooks GitHub repository at `managed_agents/example_data/pr_review/tinyshop`. It is a made-up shop service with a catalog, stock, orders, coupons, payments, shipping, emails and reports.

The written expectations are in its `RULES.md` file, titled "Rules the code must keep", which lists 35 numbered rules for the sample code. To orient the class, she can point to the parts that the README names. Everything lives in memory in `tinyshop.store.Store`, which can be saved to JSON and loaded again, `tinyshop.app.build_shop()` wires the parts together, and `tinyshop.api.handle()` is the way in.